An auction house allowed its lot-description writer $900 a month, yet requests were refused after roughly $600 of total company usage. The house's manager suspects a bug, since the larger number was accepted without complaint.

Two separate settings are involved in Linked billing, the beta Claude Platform OAuth feature through which the house pays for the app. The app's spend cap is a monthly US dollar limit on what that one app can bill the customer. The organization's **Monthly spend limit** covers all of the organization's usage and is set under Spend limits (https://platform.claude.com/spending/spend-limits). The app's cap is allowed to be higher than the organization's limit.

Either setting can refuse the app's billed requests with `linked_organization_spend_limit_reached`, and so can a lack of credit that can pay. The manager should check the organization's limit and credit as well as the $900 cap.